**Q: Our lab is on a Team plan and the Claude Science desktop app won't let anyone in anymore. I assumed it would just show up in Claude for us. Why doesn't it?**

The standalone Claude Science app closed to Team members on December 16, 2026. Enterprise access ended later, on January 8, 2027. The replacement, Claude Science (beta) inside Claude, does not appear for an organization's members automatically. Two conditions have to be met: it must be available for your organization, and an admin must turn it on. Having had the old app enabled doesn't satisfy the second condition. Ask your admin to open **Organization settings > Claude Science** to check availability and run **Set up**. Your projects, chats, and saved files from the app are still on the computer or server where you used it.